**I put the `apr_...` ID from an earlier response into the URL for listing Claude Tag Bundle domains. Is that the right value for `bundle_id`?**

No. An ID such as `apr_01SvpyRQK3nN6eH9uhRA7n1q` appears as the `id` of an individual Bundle Domain, which is one entry in the list. The `bundle_id` path parameter of List Bundle Domains, a beta Claude API organization endpoint, needs the identifier of the Claude Tag Bundle itself. That value is a string beginning with `capp_`, for example `capp_011CZkZjLP1cWxj5EtMmdgbq`. It goes into the path `/v1/organizations/claude_tag/bundles/{bundle_id}/domains`. If you already have a response in hand, look at the `bundle_id` field of an entry: in the documented example it holds the `capp_` value.